**Q: Before I connect Blackthorn Forge MCP, I want to check my understanding: Claude doesn't get my Salesforce password, does it?**

Your understanding matches what Blackthorn states. According to Blackthorn, Claude never sees your Salesforce password when you use Blackthorn Forge MCP, the company's MCP server for managing Salesforce events. The connection uses Salesforce OAuth 2.0 + PKCE, a standard method of authorizing access. Blackthorn also says that refresh tokens are encrypted at rest. A refresh token is the credential that an OAuth connection uses to renew its access, and "at rest" means while it is stored. Both claims come from Blackthorn's listing in the Claude marketplace.